Whether a company trades at a premium or a discount to its peers is the question one figure in S&P Global's earnings preview answers at a glance. Companies are ranked from the highest P/E (price-to-earnings ratio) to the lowest as horizontal bars, with a navy bar (#1a1a4e) for the company being previewed and light blue bars (#85c1e9) for competitors. In the earnings-preview-beta skill's report template this is the LTM P/E comparison chart, and each company is passed to `createPEChart` in this form:

```js
{ label: 'WMT', pe: 28.1, isSubject: true }
```